**Forcing a truncated reply on purpose**

Mateo added retry logic to his invoice-sorting script weeks ago and has never seen it run. The script calls Claude Opus 5 with structured outputs, the Claude API feature that takes a JSON schema in `output_config`. It is meant to try again with a higher limit whenever the response's `stop_reason`, which tells why Claude stopped, equals `max_tokens`.

He can trigger that path deliberately. The `max_tokens` value in a request limits how much Claude can think and write, so a tiny value leaves too little room to finish the JSON. Mateo sets `max_tokens` to 20 in the first request only and keeps the higher limit on the second. Claude's reply should get cut off, and the script should then try again. Once he has watched the retry happen, he changes `max_tokens` back to its usual value.